For workloads on Claude Platform on AWS, discounted retries after a refusal are listed for three model families. Fable is covered in versions 5.2, 5.1 and 5, Opus in 5.6, 5.5 and 5, and Sonnet in 5.6 and 5.5, eight models in total. Neither Claude Mythos 5.2 nor Claude Mythos 5.1 appears, although both are supported on the Claude API. The list applies to fallback credit, offered in beta on the Messages API.